An application still running on a Claude 4.x model may be able to adopt programmatic tool calling (Claude invoking tools from code in a code execution container) without switching models. Five 4.x models qualify, and the five are the same across the Claude API, Claude Platform on AWS, Claude Models on Google Cloud (Anthropic managed), and Microsoft Foundry (hosted on Anthropic). Claude Haiku 4.5 is not one of them. The qualifying models are Claude Sonnet 4.6 and Claude Opus 4.5, 4.6, 4.7, and 4.8.